Three weeks into the reading plan that Claude built for him, a gerontology researcher named Anselm notices that almost none of his papers study older adults. He does not want to restart the search or bolt a few stray references onto the end of his list.

A follow-up prompt to Claude handles this. When a researcher spots a gap in coverage, such as a specific mechanism, population or intervention, Claude can search the connected PubMed database for papers addressing it, evaluate them, add the most relevant ones to the roadmap (the reading guide document), and show where they belong in the reading order. Anselm names his gap in the brackets:

```
I'm seeing a gap in my coverage of [specific mechanism/population/intervention]. Search PubMed for papers specifically addressing this, evaluate them, and add the most relevant ones to my roadmap. Where do they fit in my reading sequence?
```